**Practice problems: output spending on the Claude API, with solutions**

**Problem 1.** A summarizer returns six paragraphs where three bullet points would do. A second workload gives short answers but reasons at great length first. Which control suits each?

*Solution.* For the summarizer, state the precise shape of the output in the prompt, preferably with an example. For the second workload, lower the effort parameter (`output_config.effort`), which scales how much the model thinks. `max_tokens` is the wrong instrument for trimming reasoning.

**Problem 2.** An engineer proposes halving `max_tokens` on a coding agent and points to lower spend per attempt. Evaluate the argument.

*Solution.* The metric that matters is cost per solved task. In Anthropic's coding runs, a tight cap truncated a large portion of attempts and few of those were solved. Each attempt was cheaper, but the number of solves shrank proportionally, so cost per solve did not improve.

**Problem 3.** A shared configuration is edited to disable `thinking` for every model in a fleet. What can go wrong?

*Solution.* Requests can fail outright. Some current Claude models answer a disabled `thinking` configuration, or one with a token budget, with a 400 error. Each target model's accepted settings need checking before the edit ships.

**Problem 4.** A workload that never used thinking moves to a Claude model on which thinking is always on. Prompts are unchanged, yet billed output tokens rise. Explain, and name the control to adjust.

*Solution.* The model now reasons on requests that previously involved no thinking, which can increase output billing. Where thinking cannot be switched off, effort is the main means of controlling that spend. It trades capability for cost, so test each level against an evaluation set.